Cryptographic hashes and token-count estimates are all that the Claude API keeps about a request in order to compare it with a later one. This data is filed under the response `id`, confined to the organization and workspace that sent the request, expired after a short period, and put to no other use. It is created only when a Messages API request opts in by including the `diagnostics` object. In cache diagnostics, the feature for tracing prompt cache misses, this stored data is called a fingerprint.